A hobbyist building a home assistant has some tools that live in his own Python program and others offered by a separate server. He wonders whether he needs two agents, one for each kind.

He does not. The `Agent` class in the `agents` project of anthropics/claude-quickstarts can hold local tools and MCP server tools together. Local tools go in the `tools` list, and MCP servers go in the `mcp_servers` list. The README's example uses `ThinkTool` as its local tool:

```python
from agents.agent import Agent
from agents.tools.think import ThinkTool

agent = Agent(
    name="MyAgent",
    system="You are a helpful assistant.",
    tools=[ThinkTool()],  # Local tools
    mcp_servers=[
        {"type": "stdio", "command": "python", "args": ["-m", "mcp_server"]},
    ]
)
```

Note that the list receives an instance, `ThinkTool()`, imported from `agents.tools.think`. This one agent then has both kinds of tool.